**Pull request description (example, November 2025): tighten tool handling in the deployment agent**

*Summary.* This change to our Python agent on the Claude API replaces the handwritten tool loop and adds schema guarantees to tool inputs. The agent stays on Claude Sonnet 4.5.

*Why this model.* The agent plans multi-step deployments and edits code. At its launch on September 29, 2025, Claude Sonnet 4.5 was described by Anthropic as its best model for complex agents and coding, with the highest intelligence across most tasks. It is also one of the two models, with Claude Opus 4.1, that the structured outputs beta supported when it launched on November 14, 2025.

*Change 1: tool helpers.* The Python SDK received tool helpers in beta on September 17, 2025, as did the TypeScript SDK. They simplify creating and executing tools in two ways: type-safe input validation, and a tool runner that automates tool handling in conversations. The tool runner takes over from our custom loop.

*Change 2: structured outputs.* This feature gives guaranteed schema conformance for Claude's responses. Of its two modes, we adopt strict tool use, which is the one for validated tool inputs. The other mode, JSON outputs, is meant for structured data responses. Our agent ends with a prose summary for a human, so it has no use for that mode today.

*What reviewers should check.*

- Requests carry the beta header `structured-outputs-2025-11-13`, which enables structured outputs during the beta.
- The model setting is not switched to anything outside Claude Sonnet 4.5 and Claude Opus 4.1 while this header is in use.
- Both additions were betas at the time of writing, and the changelog entry says so.